A prompt caching marker need not sit on a system prompt block when using the Claude API from C#. It can also go on a tool definition or on the request itself. The SDK uses the same property name in each place: `TextBlockParam` has `CacheControl`, tools have `Tool.CacheControl`, and the request has `MessageCreateParams.CacheControl`.

```csharp
// Initializer line for a TextBlockParam, a Tool, or MessageCreateParams
CacheControl = new CacheControlEphemeral(),
```